**Does each part of Claude Code have its own permission syntax?**

*I have allow rules in my settings. Now I'm scripting Claude Code and also writing a skill. Is there a different syntax to learn for each?*

No, one rule format, `ToolName(specifier)`, works in all of these places:

- `permissions.allow` and `permissions.deny` in settings
- the `/permissions` interface
- the `--allowedTools` and `--disallowedTools` CLI flags
- the `allowedTools` and `disallowedTools` options in the Agent SDK
- a skill's `allowed-tools` frontmatter

A rule like `Bash(npm run *)` is written identically in each. What goes inside the parentheses depends on the tool: a command pattern, a path pattern, a domain and so on. For your script, the `--allowedTools` flag is the way to pre-approve tools. Hook `matcher` fields are different and take bare tool names.